**If I self-host the sandbox for Claude Managed Agents, is security all on Anthropic, or all on me?**

Neither party carries all of it. Security for self-hosted sandbox environments in Claude Managed Agents (beta) follows a shared responsibility model.

The session itself is split between two sides. Tool execution happens in infrastructure you control, where your environment worker, a process you run, executes each tool call locally. Anthropic keeps running the agent and stores its skills and memory stores, while your sandbox holds a copy for the session. Tool inputs and outputs still travel to Managed Agents on Anthropic's side so the model can receive results and choose what to do next.